The team behind a travel booking chatbot is switching its itinerary route to a newer Claude model, and the lead plans to copy the old configuration over unchanged. An effort sweep is the recommended step at this point. Effort is the Claude API setting for how many tokens Claude spends on a response, and a sweep sends one prompt at every effort level and compares tokens and time.

Two moments call for a sweep: adopting a model and tuning a route in an app. Each model is calibrated differently, which is why the old choice needs rechecking. The team should feed the sweep real itinerary requests from the chatbot in place of a sample prompt. They should also read the answers at each level, alongside the token counts and timings.